Three situations call for three different comparisons when Claude API resources are managed from files. If you edited a file, the fingerprint of the last-sent content, stored as `hash`, reveals it. If an agent or skill was changed outside the files, its current version differs from the recorded one. If any other kind, such as a deployment or memory store, was changed that way, the evidence is the `updated_at` timestamp kept in `stamp`. `ant apply` (`ant` CLI 1.30.0 or later) records these values in `claude-lock.json`.